Claude Opus 5's lifecycle can be read from three entries. Its release date was July 24, 2026. Its retirement entry reads "not sooner than July 24, 2027", a floor set one year after release and not a fixed shutdown day. Its status is Active (legacy), so requests to `claude-opus-5` on the Claude API still work. Developers using it should consider migrating to Claude Opus 5.6, which is now the current model in the Opus line.